Latency and horizontal scaling are examples of the non-functional, transport-level requirements that enterprises have when they deploy the Model Context Protocol (MCP). Such needs are delivered to the Transports Working Group (Transports WG) in bundled form. The group that assembles them and hands them over as input is the MCP Enterprise Interest Group, a forum of enterprise practitioners.